A support engineer has inherited a Zoom integration from a colleague who left. On some days she needs an explanation, on others sample code, an error table or an endpoint list, and she wants to know where each kind of help lives.

The `build-zoom-rest-api-app` skill in the Zoom plugin of Anthropic's knowledge-work-plugins repository organizes its documentation under `rest-api/` into four folders:

- `concepts/` holds API architecture, authentication flows and rate-limiting strategy.
- `examples/` holds complete working code for meetings, user management, recording downloads via webhooks, a webhook server and GraphQL queries.
- `troubleshooting/` holds `common-errors.md` and `common-issues.md`.
- `references/` holds 39 domain-specific reference files, such as `meetings.md`, `users.md` and `phone.md`.

An unfamiliar Zoom error code sends her to `troubleshooting/common-errors.md`, which tabulates HTTP codes and Zoom error codes. A question about Zoom Phone endpoints sends her to `references/phone.md`.